For a hotel group's daily cost table, the developer plans columns for brand, country and team across all of March, plus a column for which model was used. He wants to know whether one call can deliver it.

In the Usage and Cost Analytics API, grouping by project or project tag is in beta under the header `analytics-usage-cost-2026-08-24`. With `time_bucket_width` set to `1d` or not set, `group_by[]` can hold up to 5 project tags, so his three tags fit. The longest range is 31 days, which covers March.

The model column changes that. Adding another dimension such as `model` cuts the longest range to 3 days and makes `ending_at` required. Every dimension counts as another dimension except `claude_project_id`, project tags, `cost_type`, and `token_type`. He can drop `model` or request 3 days at a time. A request over the limit returns a `400` error.